**Case study: one session, two repositories, three skills named `code-review`**

An engineer using Claude Managed Agents (beta, header `managed-agents-2026-04-01`) starts a cloud sandbox session that mounts two trusted GitHub repositories, `frontend` and `backend`. Each has `.claude/skills/code-review/SKILL.md` at its root. The agent's `skills` array also attaches an uploaded custom skill named `code-review`.

**At start.** The platform scans both root `.claude/skills` directories. Skills found in repositories work alongside attached ones, and a shared name removes nothing. All three `code-review` skills are available, and the agent receives each under its own path.

**Which revision is loaded.** The `frontend` resource sets `checkout` (`Checkout` in C# and Go) to a release branch, so its skill reflects that branch. The field can also name a commit. The `backend` resource leaves `checkout` unset, so its skill comes from the default branch.

**A skill that was not announced.** The `backend` repository also contains `services/payments/.claude/skills/refunds/SKILL.md`. Because that `.claude/skills` directory is inside a subdirectory and not at the root, the agent hears nothing about it at session start. It may come to light if the agent reads files under `services/payments`.

**An edit during the session.** A colleague pushes a corrected `code-review` skill to the default branch of `backend` while the session is running. The session does not pick it up, since the scan ran once at the beginning. The engineer starts a new session to load the update. That new session takes in the colleague's commit with no review by the platform, as it would any other commit on that branch.